**Q: My app code sets the `WWW-Authenticate` header correctly, and when I test from my hosting platform's own console everything looks fine. Claude still can't connect to my MCP server. What am I missing?**

Something between your application and the internet may be changing the response. A proxy or hosting platform in front of an MCP server can rename or drop the `WWW-Authenticate` header. It can also answer `403` on the `/.well-known/` paths before the request ever reaches your application. Either one can break the OAuth discovery that Claude performs before it connects to an authenticated connector. Don't rely on a tool that runs inside the platform. Check the response at the deployed edge with `curl` from a public network:

```bash
curl -i https://your-server.example.com/.well-known/oauth-protected-resource
```